A university's course catalog team drops every failed item from its bulk Claude run into one spreadsheet, and a student worker guesses which ones are worth sending again. The Message Batches API already supplies the information behind that decision.

When a result's `result.result.type` is `"errored"`, the error's type sits two levels down, at `result.result.error.error.type`. The value `"invalid_request_error"` means that the request failed validation and must be corrected before it is retried. Any other value is handled as a server error, which is safe to retry. Inside the TypeScript loop over `client.messages.batches.results()`:

```typescript
if (result.result.type === "errored") {
  const apiError = result.result.error.error;
  if (apiError.type === "invalid_request_error") {
    console.log(`[${result.custom_id}] Fix the request, then retry`);
  } else {
    console.log(`[${result.custom_id}] Server error, safe to retry`);
  }
}
```

Only the first group needs a person's attention; the second can be resubmitted automatically.